**Shared support bot, runs around the clock, five of us maintain it, and it has to use a key. Whose Claude key goes in?**

None of yours. Give the bot a service account key, the type of Developer API key that acts as a service account and not as a person. A personal key stops working when its owner leaves or is removed from the organization, which would take the bot down with it. A service account key keeps working through one person's departure and stops when the service account is archived. On Claude Platform, only organization admins can create service account keys, so ask one if you aren't an admin. In the Claude Console, the admin chooses the service account as the **Linked account** when creating the key.